`environments/`, `memory_stores/`, and `skills/` are directories in an `ant apply` project (`ant` CLI 1.30.0 or later). The first two contain YAML files, one per environment or memory store, each holding the request body for that kind's create endpoint on the Claude API. A skill differs: it is a directory with `SKILL.md` at its root, kept under `skills/` by convention and uploaded as one bundle. A file such as `environments/cloud.yaml` reads:

```yaml
name: review-env
description: Cloud container with limited networking for review sessions.
config:
  type: cloud
  networking:
    type: limited
    allow_package_managers: true
```